An artifact is how Claude Cowork publishes a renewal risk audit for others to view. Leadership opens one link, with filters for segment, owner, and risk, whereas a spreadsheet is only a snapshot. A request like this one produces it:

```
Publish that renewal-risk table as an artifact for sales leadership, filterable by segment and owner.
```